**Worked example: scoping a PHP research assistant for Bedrock**

A developer wants a PHP chat assistant that runs Claude through Amazon Bedrock's `bedrock-runtime` endpoint. The wish list has four items: token-based login, web research, handling for long conversations, and fallback. Each one is checked against what the endpoint offers.

Login comes first. Anthropic's PHP SDK builds a Bedrock client from a bearer token, with no AWS credentials, through `Bedrock\Client::withApiKey`, which takes the token and then the region:

```php
<?php

use Anthropic\Bedrock;

$client = Bedrock\Client::withApiKey('your-bearer-token', 'us-west-2');

$message = $client->messages->create(
    maxTokens: 1024,
    messages: [
        ['role' => 'user', 'content' => 'Suggest a reading plan on soil science.']
    ],
    model: 'us.anthropic.claude-opus-4-6-v1',
);
echo $message->content[0]->text;
```

Web research runs into a limit. Web search and web fetch are server-side tools, and `bedrock-runtime` supports none of that group, which also contains code execution and advisor. The MCP connector, Agent Skills, programmatic tool calling and Claude Managed Agents are unavailable too, so they offer no way around it. Tool use is supported and remains in the design.

For long conversations, the developer notes two betas offered through the InvokeModel API. One is compaction on demand, which summarizes a conversation and is limited to supported models. The other is Resumable Messages.

Fallback is the final item. The `fallbacks` parameter, which provides server-side fallback, isn't supported on this endpoint, so the PHP application follows the client-side fallback pattern.